The costume shop at a regional theater has tuned Claude for its own Slack channel, and the theater's developer wants to back those customizations up by script. They never show up in his listing, and a direct request gets `404`, though the channel plainly behaves as customized.

A likely reason is that Claude Tag manages that Bundle for itself. A Claude Tag Bundle holds instructions, repositories, plugins, credentials, and domain entries. The Claude Tag API (beta, Claude Enterprise organizations only) leaves managed Bundles out when it lists Bundles and answers requests for them with `404`. A channel's own Bundle is one example: Claude Tag creates it for the channel, and people change it in claude.ai. His script shouldn't report such a Bundle as deleted on the strength of a `404`, and edits to it have to happen in claude.ai.